An eyewear retailer is designing a frame finder: shoppers answer a few questions, Claude returns frame IDs, and the store's code looks them up. The company already uses a customer-managed key with Claude Platform, set up by a different team, and the developer hasn't thought about it while planning.

It deserves a look before any building starts. The design relies on structured outputs, which have Claude return schema-shaped values such as product IDs. They serve here as the guardrail that keeps the offering non-promptable, meaning the product enforces what end customers can send or see. A customer-managed key turns off or changes certain features, and with some models structured outputs are among them. The developer should check Anthropic's list of what the key turns off or changes, and see whether structured outputs are affected for the model the frame finder will call.